`stop_reason` is the field of a Claude Messages API response that tells why the response ended. Its values include `end_turn`, and `max_tokens` when the request's `max_tokens` limit ends the response. The same object holds `id`, `type`, `role`, a `content` array of blocks, `model`, `stop_sequence` and `usage`. This response came from Claude Opus 5.6:

```json
{
  "id": "msg_01XFDUDYJgAACzvnptvVoYEL",
  "type": "message",
  "role": "assistant",
  "content": [{"type": "text", "text": "Hello!"}],
  "model": "claude-opus-5-6",
  "stop_reason": "end_turn",
  "stop_sequence": null,
  "usage": {"input_tokens": 12, "output_tokens": 6}
}
```